A prior-authorization specialist assembling evidence for a request sees that a tool has reported a patient as using oxygen at home. Confirming it would normally mean opening the note and searching for the sentence.

The review table of the clinical-note-extract skill, in the healthcare plugin of Anthropic's anthropics/healthcare GitHub repository, removes that search with its span column. A span is the verbatim text from the note that a value was taken from, and the column lets a clinical reviewer accept or reject each row without re-reading the note. The skill's sample table includes this row:

| variable | value | assertion | span | status |
|---|---|---|---|---|
| home_o2 | true | present | "on 2L home O2" | ✓ |

The specialist compares the value `true` with the quoted words "on 2L home O2" and decides on the row from that comparison.